**`focus: true` and keyboard focus for Claude Code mod panes**

Opening a pane with `focus: true` from a command makes a Claude Code mod's pane take keyboard focus as it opens. Focus matters because the mod's hotkeys do nothing when its pane or band (the area above the prompt where mods draw) doesn't have it. A user can move focus there by hand: press Ctrl+X then Tab, or click the pane or band in fullscreen rendering.